Kenji wrote his team's Claude Code instructions a while ago. One step tells Claude to run the long integration tests in the background and then fetch the results with a dedicated tool for task output. He is cleaning up the instructions and wants to know whether that step is still the right approach.

The tool in question is `TaskOutput`, and Claude Code 2.1.83 (March 25, 2026) deprecated it. The recommended replacement was the `Read` tool, used on the background task's output file path.

Kenji rewrites the step so that it no longer mentions `TaskOutput`. The new wording tells Claude to start the tests as a background task and, when results are needed, to use `Read` on the output file path of that task. He also searches the team's other prompts and agent definitions for `TaskOutput` and updates them the same way.